RBAC, or role-based access control, determines who in an organization can access Claude Cowork, Claude Code, and other Claude product surfaces. It works through custom roles that admins assign to groups. One condition limits its reach: custom roles apply only to users whose role is set to Custom, so a user on any other role is not governed by the custom role assigned to their group.